A budget owner at a hospitality group wants two buttons in her internal portal, yes and no, for staff who ask for a higher Claude spending cap. Her developer wires them to the beta spend limit increase request methods of the Anthropic TypeScript SDK.

The yes button calls `client.beta.organization.spendLimits.increaseRequests.approve(spendLimitIncreaseRequestID, { ...params })`. It sends POST /v1/organizations/spend_limit_increase_requests/{spend_limit_increase_request_id}/approve and returns `IncreaseRequestApproveResponse`. The no button calls `deny` with the same argument shape, which sends POST /v1/organizations/spend_limit_increase_requests/{spend_limit_increase_request_id}/deny and returns `BetaSpendLimitIncreaseRequest`.

```typescript
// client: Anthropic TypeScript SDK client
const { increaseRequests } = client.beta.organization.spendLimits;

// yes button
const approved = await increaseRequests.approve(spendLimitIncreaseRequestID, { ...params });
// no button
const denied = await increaseRequests.deny(spendLimitIncreaseRequestID, { ...params });
```

The two methods return different types, so the developer's result handling must account for both `IncreaseRequestApproveResponse` and `BetaSpendLimitIncreaseRequest`.